Food bank volunteers email their availability, and a PHP scheduler asks Claude to pull out contact details and shifts. The developer wonders which rules actually travel to the Claude API and which stay on her server.

For structured outputs, the stable Claude Platform feature that applies a JSON schema to Claude's reply, the PHP SDK sends five `#[Constrained]` arguments in the schema for the API to enforce: `description`, `format`, `const`, `itemClass` and `minItems`. The last accepts only 0 or 1.

```php
class Shift implements StructuredOutputModel { use StructuredOutputModelTrait; public string $day; }

class Volunteer implements StructuredOutputModel
{
    use StructuredOutputModelTrait;

    #[Constrained(description: 'Contact address', format: 'email')]
    public string $email;

    #[Constrained(itemClass: Shift::class, minItems: 1)]
    public array $shifts;
}
```

Every constraint in this example is API-enforced. "At least one shift" fits `minItems: 1`, whereas "at least three" is outside the permitted values. By contrast, `minimum`, `maximum`, `multipleOf`, `minLength` and `maxLength` are removed from the sent schema and validated by the SDK.